**On one of our Macs I see a Claude Science process running from `~/.claude-science/bin`, not from Applications. Is that normal?**

Yes, that matches one of the two ways the now-closed Claude Science desktop app runs on macOS. The app itself is named **Claude Science** and sits either in the **Applications** folder or in the **Applications** folder inside the member's home folder. Which program file executes depends on how it opens. If Claude Science opens in a browser tab, it runs from a copy at `~/.claude-science/bin/claude-science`, which is what you're seeing. If it opens in its own window, the program runs from inside the app instead.